**Three things called read-only**

A developer at a meal delivery company sees a rule marked **Read-only** in claude.ai. She assumes her automation can't edit it and begins hard-coding the rule into a skip list.

That label is the wrong signal. The rule is a domain entry in a Claude Tag Bundle, which her automation manages with the Claude Tag API, in beta for Claude Enterprise organizations only. The **Read-only** label in claude.ai describes the methods that an entry allows. The API's `read_only` field is unrelated to that label, and it is also unrelated to Claude Tag read-only mode.

The `read_only` Boolean is `true` when an entry has a setting that the API can't set, such as a condition. Updating or deleting such an entry returns `400` with `domain_read_only`. Her automation should fetch the entry with `GET /domains/{domain_id}` under the Bundle's URL and check that field.